**Two sets of instructions for the same stop**

A developer at a furniture-assembly-guide company finds one procedure for handling a stopped turn under tools, and a different one under the continuation option she just enabled. Her manager also asks which terms cover that option.

The option is Resumable Messages, which lets a paused Claude API turn continue from a token. Once a request enables it, its rules for SDK helpers, tools, message threads, Message Batches and other features replace those features' own steps for the same stop.

On terms: it is a beta feature, requested with the beta header `resumption-2026-10-08`. It is provided under the company's agreement with Anthropic, such as the Commercial Terms of Service, and under the Beta Services section of the Service Specific Terms.